# Who does what when web tools come to a self-hosted Claude Managed Agents server

Giving agents `web_search` and `web_fetch` involves several parties, each with a separate job.

**The Anthropic account team** handles requests for access to self-hosted Claude Managed Agents. People whose Claude Console organization already has access skip the request: they sign in to the Claude Console and switch to that organization.

**The operator** drives the four enabling steps in order: verify that the inference provider supports the web tools that are needed, get confirmation from the owner of any model gateway, edit the settings file, and apply the change. The edit is:

```yaml
web_tools:
  enabled: true
```

The operator also accepts the consequence. Session text can travel in search queries and fetched URLs to the provider's search service and to the sites that agents read.

**The gateway owner**, where a model gateway is in use, confirms that both tool definitions pass through unchanged to a provider that runs them. A rejection at the gateway makes every turn fail for agents with the default toolset, so the damage goes beyond lost web access.

**The inference provider** runs the searches and fetches. It also bills the operator for the model request that each fetch adds.

**Agent authors** keep their agents within the server-wide `web_tools` limits. The server won't save an agent that conflicts with them, such as one that names a domain the operator hasn't allowed. An agent that predates a limit and now conflicts with it needs an update before anyone starts sessions with it.